A reader of brand guidelines produced by Tribe AI's Brand Voice plugin for Claude Cowork can check where they came from before reading any advice. At the top, the guidelines state how many documents were processed and how many conversations were analyzed, name those materials, say whether a discovery report fed in, and give one overall confidence rating of High, Medium or Low. The creation date, the version number (raised on each update) and, where one exists, the replaced version's date appear there too. The plugin's guideline template calls this opening block Generation Metadata.